**Q: Already read aws.amazon.com/bedrock/pricing. Does Anthropic publish anything of its own on Claude pricing for Bedrock?**

It does. Look in Anthropic's documentation for "Cloud platform pricing", which is where Anthropic gives its pricing details relevant to Claude on Amazon Bedrock. That makes three references for someone using the `bedrock-runtime` endpoint through the `InvokeModel` or `Converse` API. One comes from Anthropic: "Cloud platform pricing". The other two come from AWS: the Amazon Bedrock pricing page that you have already seen (https://aws.amazon.com/bedrock/pricing/) and the Bedrock pricing guide in the AWS documentation (https://docs.aws.amazon.com/bedrock/latest/userguide/bedrock-pricing.html).